Workspaces, workspace members, external keys, and external storage share one credential rule in the Anthropic Terraform provider: they need either an `ant` CLI profile with the `org:admin` scope or an Admin API key. Organization webhooks accept the same two kinds of credential with an added condition. An Admin API key works for webhooks, but an `org:admin` profile works only when it is tied to the default workspace.